User prompts are a more effective place than SKILL.md for explicit encouragement, according to Anthropic's guide to building skills for Claude. The lines it has in mind are "Take your time to do this thoroughly," "Quality is more important than speed" and "Do not skip validation steps." They are meant for cases where a skill loads but is not followed owing to what the guide calls model "laziness," and its example groups them under a `## Performance Notes` header.